Some markets account for an outsized share of a company's risk calibration: heavy EU exposure, one state's regime, or a country where talks with a local regulator are under way. Anthropic's Product Counsel plugin asks about such markets during setup, together with the location of employees and data centers and whether the user base is US-only, US + EU or global. An approximate answer is accepted. These are the jurisdiction-footprint questions in Part 1 of the product-legal `cold-start-interview` skill, in the anthropics/claude-for-legal repository.